The claude-api skill, which captures details that make Claude API code work well, can guide a developer through context compaction for an agent. Anywhere the skill is available, the developer can ask Claude:

```
Add context compaction to my agent.
```

In response, the skill walks the developer through the compaction primitives and the agent patterns described in Anthropic's docs.